**The Claude Service Partners Directory**

The Claude marketplace includes a page called Service partners, at claude.com/marketplace/service-partners. It is a directory of certified experts that an organization can bring in to roll Claude out across the entire organization. The directory lists 420 partners in total under the heading "All partners."

Partners are grouped into three tiers, named Global Premier, Preferred and Select, and each listing carries its tier as a label. A listing can also carry a second label, "Reseller." Classmethod is an example, since it is marked both Preferred and Reseller.

The page opens with a group of partners from each tier. The firms shown under Global Premier partners include Accenture, Bain & Company, Boston Consulting Group, Capgemini, Cognizant and Deloitte. Under Preferred partners, the page shows Aivar Innovations Private Limited, Bounteous, Caylent, CI&T, Classmethod and Entelect. The Select partners on display include 10Clouds Financial Institutions, 10K Advisors, 28Stone Consulting, 3Pillar Global, A.Team and Accedia.

These three groups of six add up to eighteen firms, a small part of the 420 in the full list. A firm that is missing from the opening groups may therefore still be a Claude service partner. A reader who wants to check a particular firm should look through "All partners" and read the tier label on the firm's entry there.